**My understanding is that streaming with tools in the Claude Java SDK means giving up the tool runner and writing my own loop. Is that so?**

It isn't. The tool runner, the Claude Java SDK helper that runs your tools across the turns of an exchange, can stream. Call `toolRunner.streaming()` and it yields one `StreamResponse` per turn, so you read a separate stream of events for each turn instead of a single stream for the whole exchange. The runner still executes the tools, which means you get streamed output without writing the tool execution yourself.

One behavior matters when you write the tools. The streaming runner skips a call that `max_tokens` cut off, but it runs a call whose input is invalid JSON, so each tool should check its own input.